**Hiding the web page is not a pause button**

During a warehouse move, the developer of a bicycle-parts reordering tool wants its agents to go quiet for a weekend. Her idea is to switch off the browser interface of the company's self-hosted Claude Managed Agents server and assume that everything behind it stops too.

It won't. The interface is the server's console, and it is turned off with this entry in the settings file, followed by a restart of the servers:

```yaml
console:
  serve: false
```

The effect is narrow: the server no longer serves the console webpage. Agents and sessions go on working through the API, so the reordering tool's code can still use them all weekend. The setting suits a team that wants no browser interface, and it does nothing for her goal of halting agent work.